Halfway through setting up Claude to read his Outlook.com mail, a freelance illustrator named Kofi hits a dialog offering two kinds of account. He uses the address for paid commissions, so he hesitates over which one applies.

The steps for connecting a personal Microsoft account to Claude are short. On the web, Kofi opens Connectors and adds the Microsoft 365 connector. The Connect Microsoft 365 dialog offers "Personal account" and "Work or school account", and he chooses "Personal account".

That is the right pick because his address is his own Outlook.com account, and the personal option is the one for Outlook.com, Hotmail, Live, and MSN accounts. It is available on the Free, Pro, Max, and Ultra plans with no admin needed. Someone on a Team or Enterprise plan isn't shown it.